**Q: I'm paging through our Claude Enterprise RBAC groups and assumed I could send `page=2`, `page=3` and so on. Is that how it works?**

It isn't a page number. On the Claude API's List RBAC Groups endpoint (`GET /v1/organizations/rbac_groups`), `page` is an optional string query parameter that carries a token. Make the first request without it, read `next_page` from the response, and send that value as `page` in the following request to get the next batch of groups.

```bash
curl "https://api.anthropic.com/v1/organizations/rbac_groups?page=eyJjdXJzb3IiOiAicmJhY19ncm91cF8wMSJ9" \
    -H 'anthropic-version: 2026-10-21' \
    -H "Authorization: Bearer $ANTHROPIC_API_KEY"
```

The token shown is a sample, so substitute the one your previous call returned. Only Claude Enterprise organizations can use the RBAC Groups API.